Meridian Connector for QuickBooks, a Claude marketplace plugin that lets Claude write to QuickBooks Online, lists a set of tools for creating transactions. They include `create_bill`, `create_bill_payment`, `create_deposit`, `create_expense`, `create_invoice`, `create_journal_entry`, `create_sales_receipt` and `create_vendor_credit`. Alongside these creation tools, the connector also has one named `delete_transaction`.